**Full** is the network access level to select when a Claude Tag environment needs to reach any domain. The environment list displays this level as **Full access**, so the two labels refer to one setting. An environment is the sandboxed compute configuration for a Slack channel's sessions. When the work needs only specific hosts, the admin instead lists those hosts in the new environment's network access setting.